**If I list next quarter's public key in `CMA_AGENT_IDENTITY__PUBLISHED_KEY_FILES` early, could our self-hosted Claude Managed Agents server start signing with that key before we're ready?**

No. That variable sets `agent_identity.published_key_files`, the paths of extra PEM public keys for the key set, meant for rotating the signing key. Listing a key there doesn't make the server sign with it. Agent tokens are signed with the key in whichever of `key_file`, `key_secret`, or `kms_key` you configured.

Listing doesn't publish the key by itself either: give the list to `export-issuer` and publish its files again so the key reaches your web host. After each key change, update the key set at every URL that serves your keys.